# Runbook: the primary model is unavailable and the conversation is already compacted

**Scope.** A Claude API harness that uses on-demand compaction (beta `compact-2026-09-04`) and holds a history made of a signed `compaction` block (the summary) followed by kept turns (messages appended after the compaction request, with their thinking).

**Step 1: confirm that the fallback supports the beta.** If it does, the block will be accepted there. It is also accepted when the fallback route sends a different `system` or `tools`.

**Step 2: work out whether the kept turns' thinking survives.** All three statements must be true:

1. The fallback model can read that thinking.
2. Each compaction request made since the thinking was produced ran on a model with preserved thinking, meaning a model whose replayed thinking blocks are checked against the conversation before them.
3. `system` and `tools` equal what the compaction request had. A `defer_loading: true` tool that nothing has referenced is the single exception.

**Step 3: decide about route-specific configuration.** If the fallback route uses its own system prompt or a shorter tool list, the cost is limited: the kept turns' thinking can be invalidated, and nothing else is affected. To make such a change without losing any thinking, compact the whole conversation so that zero turns are kept, and send the new `system` or `tools` on the request after that.

**Step 4: leave a pending compaction alone.** If a compaction request went out just before the failover, do not rewrite the messages it carried to suit the fallback. They will not be transmitted once the block is adopted, yet the API still checks the kept turns against those messages as they stood when the compaction request was sent.